Three habits that worked on Claude Fable 5 break on its successor. Forcing a tool call with a `tool_choice` of `any` or `tool` now fails with a 400. Changing an earlier turn invalidates the thinking blocks, under what is named "preserved thinking". Handing the conversation to a different model loses those blocks, unless that model is Claude Mythos 5.1, Claude Fable 5.2 or Claude Mythos 5.2. The successor with these changes is Claude Fable 5.1.